Seven ordered steps take an ideal customer profile (ICP) to a finished lead list in the Apollo plugin for Claude Code and Cowork:

1. Parse the ICP
2. Search for companies
3. Enrich top companies
4. Find decision makers
5. Enrich top leads
6. Present the lead table
7. Offer next actions

Company work comes before people work, and the results table comes before any follow-up options. This sequence defines the `/apollo:prospect` skill.